**A conversation about fast typists and Managed Agents**

Two engineers are connecting a messaging app to Claude Managed Agents (beta API).

**Ines:** People send thoughts in bursts. Do we hold each message until the agent replies to the previous one?

**Tom:** We don't need to. The server queues user events and processes them in order, so we can call `client.beta.sessions.events.send()` without waiting for a response or a particular status. In TypeScript, with `openStream` and `sendMessage` as our own wrappers for opening the SSE stream and sending a `user.message`:

```ts
const stream = await openStream(sessionId);
await sendMessage(sessionId, "Summarize the README");
await sendMessage(sessionId, "Actually also check the CONTRIBUTING guide");
await sendMessage(sessionId, "And compare the two");
```

The agent works through them in order and answers all three as one coherent turn on that stream.

**Ines:** Is sending always allowed?

**Tom:** Two states restrict it. When a call is waiting on us (`stop_reason: requires_action`) or the session is paused at its budget (`budget_reached`), only settle events such as tool results and confirmations get in. With async tools, a session that's waiting on us usually takes a `user.message` anyway.

**Ines:** And if someone types "nevermind"? As a message it would wait behind the others.

**Tom:** We map "stop", "nevermind" and "cancel" to `user.interrupt`. It skips ahead of pending user messages and forces the session to `idle`. At a budget pause it's accepted, ignored and never persisted.

**Ines:** Does the agent know why it was stopped?

**Tom:** No. It halts mid-task and never reads the interrupt as a message. If the person wants something else done, we send a follow-up `user` event saying so.